`match.condition` is an optional String on the `anthropic_federation_rule` resource of the Anthropic Terraform provider. It holds a CEL expression over the JWT's claims and covers logic that the structural fields of the `match` block can't express. Three limits apply: the expression must evaluate to a boolean, it may reference only the `claims` variable, and it cannot be constant-true. An expression such as `true` is rejected with a 400.